**Pull request: upload the greenhouse handbook once instead of encoding it per question (Python SDK)**

*Summary.* Our gardening help desk asks `claude-opus-5-6` many questions about the same handbook. Until now, each call carried the PDF as base64, which puts the encoded data in the request itself. This change switches to the Files API, Anthropic's way to upload a file and refer to it later by a `file_id`. The Files API fits when a PDF will be used repeatedly or when encoding overhead should be avoided, and both apply here.

*New code.*

```python
import anthropic

client = anthropic.Anthropic()

with open("/path/to/document.pdf", "rb") as f:
    file_upload = client.files.upload(file=("document.pdf", f, "application/pdf"))

message = client.messages.create(
    model="claude-opus-5-6",
    max_tokens=1024,
    messages=[
        {
            "role": "user",
            "content": [
                {
                    "type": "document",
                    "source": {"type": "file", "file_id": file_upload.id},
                },
                {"type": "text", "text": "Summarize the watering schedule on page 14."},
            ],
        }
    ],
)

print(message.content)
```

*Notes for reviewers.*

- The upload takes a tuple of file name, open binary file and MIME type. The returned object's `id` becomes the `file_id` in the `document` block.
- The `document` block comes first and the question second. Placing PDFs before text is a best practice for results.
- "Page 14" is the logical page number, meaning the one that a PDF viewer shows. Our prompt templates now use that numbering.

*Platform check.* We call the first-party Claude API. Amazon Bedrock, Amazon Bedrock (bedrock-runtime) and Claude Models on Google Cloud (Google managed) accept base64 sources only, and on Microsoft Foundry `file_id` sources need a Hosted on Anthropic deployment. A move to one of those platforms would require revisiting this change.